Deltas enabled by `event_deltas[]` on the Amazon Bedrock session event stream of Claude Managed Agents (beta) are best-effort previews of an event that is still being produced. The complete content is in the final event, when one is produced. If a model request ends early because of an error or an interrupt, no final event follows, and the request's terminal `span.model_request_end` closes the preview.